**A pull request merged without a prompt in a Claude Desktop task**

In a task on Claude Desktop on 3P (third-party deployments), version 19.39161.1 or later, a bundled GitHub tool can merge a pull request without the user being asked, despite the action being irreversible. The safety classifier makes that call, as it does for other built-in write tools, for calls from the task's subagents, and for scheduled task runs in the Claude tab. A tool set to `"ask"` in `toolPolicy` is among those that still prompt, and builds earlier than 19.39161.0 prompt for each call regardless. This behavior comes from running the task in Auto mode.